The `predefined_agents` list sits in the `workflows` setting of an agent's `multiagent` block in Claude Managed Agents (beta). Java and PHP call it `predefinedAgents`; C# and Go call it `PredefinedAgents`. When a workflow run, an execution of a program the agent wrote, uses an agent from this list, the thread's `agent` field shows that agent's `id` and `version`. The thread of a subagent you listed reports both values too.